Claude Sonnet 4.5 (`claude-sonnet-4-5`) and Claude Sonnet 4 (`claude-sonnet-4-20250514`) share the same headline changes when Messages API code migrates to Claude Sonnet 5.6. Thinking is always on in the new model, even when a request doesn't ask for it. Four things return errors: thinking budgets, sampling parameters (`temperature`, `top_p`, `top_k`), prefill (ending `messages` with a prefilled assistant turn), and forced tool use. The price per token is lower, while the same text yields about 30 percent more tokens.